**Editor's margin notes on a draft article about Claude system cards**

The draft explains to developers where Anthropic documents each Claude model in detail, in papers called system cards or model cards. Five sentences need changes before publication.

> "One system card covers Claude Opus 4.5 through 4.8."

Each of those versions has its own card, as does Claude Opus 4.1. Print the pattern https://www.anthropic.com/claude-opus-4-N-system-card and state that N takes the values 1, 5, 6, 7 and 8.

> "Every Claude Mythos model shares a card with a Claude Fable model."

That holds for Claude Mythos 5, 5.1 and 5.2, each paired with the Fable model of equal version. Claude Mythos Preview is the exception, documented by itself at https://www.anthropic.com/claude-mythos-preview-system-card. Give the Mythos total as four cards.

> "Sonnet card addresses always put the family name before the version."

True of Claude Sonnet 4.5, 4.6, 5 and 5.5, but Claude Sonnet 3.7 reverses the order: https://www.anthropic.com/claude-3-7-sonnet-system-card. Mention that this card has performance and safety details for Claude Sonnet 3.7.

> "Each Claude Haiku version has a card of its own."

Claude Haiku 5.5 (https://www.anthropic.com/document/claude-haiku-5-5-system-card) and Claude Haiku 4.5 (https://www.anthropic.com/claude-haiku-4-5-system-card) do. Claude Haiku 3.5 is documented jointly with Claude Sonnet 3.5 at https://www-cdn.anthropic.com/c7822cdc35ad788ec87e14b3a9d45010f1f86c38.pdf.

> "The Claude 3 Model Card has nothing on 3.5."

Reverse this claim. The card at https://www.anthropic.com/claude-3-model-card documents the Claude 3 models in detail, and the latest 3.5 addendum is part of it.